**When to start demanding the second signature**

A team building a construction scheduling tool maintains its own verifier, and its crypto library already handles ML-DSA-65. The plan is to reject anything lacking that signature from the first day it appears.

That cutoff is a week too early. The verifier checks checkpoints, the signed commitments to all entries, from the Access Transparency transparency log (beta, read through the Compliance API). Anthropic's `ml_dsa_65` key starts signing next to the ECDSA key on February 5, 2027. A custom verifier able to check ML-DSA-65 should insist on that signature as well as the ECDSA one, with one allowance: until February 12, 2027, a checkpoint missing it is still accepted.

| Date | Checkpoint without ML-DSA-65 signature |
| --- | --- |
| Before February 12, 2027 | Accept if the ECDSA signature verifies |
| From February 12, 2027 | Reject |